**Q: I'm an Owner of our Claude organization and want to point Claude Approvals at a different config repository. Isn't the Owner role enough?**

Not for a github.com organization. Before an Owner can pick another config repository, the repository that holds the organization policy, they must connect their GitHub account in the browser. That GitHub account has to be a member of the GitHub organization that the policy applies to.

There is one more requirement when the new config repository belongs to a different github.com organization: your account must be a member of both GitHub organizations. With that in place, you choose the **Config repository** at **Organization settings > Claude Ship** by clicking **Edit** on the GitHub organization's row.